**Hi, I'm new to this. My shop uses a tool that isn't on the month-end-prep list of connectors. Am I stuck?**

No. The month-end-prep skill in Anthropic's small-business plugin calls its named connectors "the tested paths, not a wall." If you want the close to use a tool that isn't connected or listed, Claude is told to offer `build-connector`. That route checks the connector directory first and otherwise connects through Zapier, and it never hand-builds against a raw API. Once the connection exists, your tool joins the skill like any other optional connector. It falls under the same approval gates too, such as the rule that Claude never voids or modifies a ledger transaction directly and the pause at Step 6 before producing outputs.